The PropertyMe plugin, an Anthropic verified entry in the Claude marketplace, connects several kinds of data to Claude. Its listing names five of them: properties, jobs, tasks, inspections and contacts. The list ends with "and more", so those five categories are not presented as the full set of connected data.